**Q: I thought that on a Mac, removing the application-data directory and the Claude folder cleared everything for Claude Desktop on third-party. Is there more?**

There are two more macOS locations in a full reset of Claude Desktop on third-party (3P). Delete `~/Library/Caches/claude-hostloop-plugins/`, which holds copies of plugins. Also delete the logs in `~/Library/Logs/Claude-3p/`. Both are in addition to the application-data directory and the `~/Claude/` user-files folder. Keep in mind that even this doesn't clear everything: sign-ins to plugin servers made outside **Code** stay in the login keychain unless the user disconnects each server first or you revoke them at the server's authorization server, and Code session transcripts in `~/.claude/projects/` stay unless removed separately.